**Why does my stream go silent when the advisor tool runs?**

*I'm new to streaming. Text flows nicely, then everything stops for a while, and I assumed my connection had died. Shouldn't I see the advisor's words coming in?*

The silence is expected. In the Claude API's beta advisor tool, the executor model consults a second model, the advisor, in a separate sub-inference, and that sub-inference is not streamed. A `server_tool_use` block with `name: "advisor"` tells you the consultation is beginning. Once its `content_block_stop` event arrives, the executor's stream pauses.

Until the advisor is done, the only traffic is the standard server-sent events (SSE) `ping` keepalive, about once every 30 seconds. A short advisor call might finish without any ping at all.